"Origin-pinned" is a label on URL-bearing configuration keys of Claude Desktop on third-party (3P) deployments. A URL that a bootstrap server delivers for such a key must share the origin of `bootstrapUrl`, the bootstrap config endpoint, or Claude Desktop drops it. Setting `bootstrapOidc`, which describes the organization's OpenID Connect identity provider, lifts the limit. Values set in an MDM profile, the local configuration file or the Enterprise Admin Console are not subject to it.